Marcus is writing the provisioning script for a fresh Ubuntu server that will compile and run a Zoom session bot. He needs the full list of packages to install so that he is not chasing missing libraries one at a time.

The Zoom plugin's video-sdk/linux skill installs the dependencies of the Zoom Video SDK for Linux with apt. The list covers build tools (build-essential, gcc, cmake), libglib2.0-dev and liblzma-dev, eight XCB libraries, and libgbm1, libxtst6, libgl1, libnss3, libasound2 and libpulse0:

```bash
sudo apt update
sudo apt install -y build-essential gcc cmake libglib2.0-dev liblzma-dev \
    libxcb-image0 libxcb-keysyms1 libxcb-xfixes0 libxcb-xkb1 libxcb-shape0 \
    libxcb-shm0 libxcb-randr0 libxcb-xtest0 libgbm1 libxtst6 libgl1 libnss3 \
    libasound2 libpulse0

# For headless Linux
sudo apt install -y pulseaudio
```

The last command is for headless Linux, a machine running without a display. Marcus's server is headless, so he keeps the pulseaudio package in his script.